**How the operator service account bills**

The operator service account of a Linked billing app (Claude Platform, beta) is the non-human account that bills your linked customers for Claude API usage. It has two ways to do so:

* It uses its own credential and names the customer's user profile.
* It bills through a customer's own OAuth access token. Such a token counts as the operator account, and it can bill only that one customer.